Without opening Ads Manager, an advertiser on Facebook and Instagram can check ad identities and account setup, manage audiences, and both list and update existing campaigns, ad sets and ads. The work happens in a conversation instead. This capability appears under the heading "Meta ops and performance" in the Claude marketplace listing for Lena, the plugin built by Extuitive.